**Troubleshooting Claude Enterprise project tags**

Project tags (beta) label claude.ai projects for usage and cost reporting. Each one pairs a tag key, the category, with a value, the code.

*The tag key I want isn't in the list.* An organization owner has to create it first, at https://claude.ai/admin-settings/tags, the tags page under **Organization settings** in claude.ai. If it was created, remember what List Project Tag Keys returns: active keys only, ordered newest first, and no more than 20 in a response unless you ask for more. The keys sit in the `data` array alongside a `next_page` field, and each object carries `type` (`"project_tag_key"`), `id`, `key`, `allow_any_value`, `created_at` and `archived_at`.

*A project can't take my value.* Check `allow_any_value` on the tag key. When it is `false` (**Predefined values only** in claude.ai), the value must be on the key's list, so add it there first. When it is `true` (**Any value**), any valid value works unless that value is archived.

*My Admin API key is missing a scope.* A scope can't be added to an existing Admin API key. Ask the primary owner to create an Enterprise Admin API key in claude.ai with every scope you need, in the organization that holds the projects.

*My organization is on Claude Console.* Project tags serve Claude Enterprise organizations. For Claude Console, the Usage and Cost Analytics API breaks cost down by workspace.